An infrastructure administrator, Kofi, handles his deployment agent's permission prompts through a tool on a server his team runs. When that server is slow to come up, the agent sits for as long as half a minute before its first turn.

That pause is expected in the Claude Agent SDK. The server is a Model Context Protocol (MCP) server, which supplies external tools to an agent, and it provides the tool set as `permissionPromptToolName`. For such a server the first turn waits up to the `MCP_TIMEOUT` value, which is 30 seconds by default.

One exception applies: an HTTP or SSE server with a cached tool list causes no wait, and the first turn starts with the cached tools. Otherwise Kofi cannot skip this wait with the `CLAUDE_CODE_MCP_STARTUP_WAIT_MS` environment variable (Claude Code v2.1.274 or later), because it applies whatever value that variable has, including `0`.